During a code review, Ibrahim reads a teammate's script that looks up a role for their Claude Enterprise organization. One line sets a header holding what looks like a date, and he wonders whether it must stay.

That header is `anthropic-version`. The Claude API's Get RBAC Role endpoint (`GET /v1/organizations/rbac_roles/{rbac_role_id}`), which returns one role by ID, lists it as an optional string header. It is not a required part of the request, and the example call for this endpoint includes it with the value `2026-10-21`:

```bash
curl https://api.anthropic.com/v1/organizations/rbac_roles/$RBAC_ROLE_ID \
    -H 'anthropic-version: 2026-10-21' \
    -H "Authorization: Bearer $ANTHROPIC_API_KEY"
```

Ibrahim can approve the line as a valid, optional header. The endpoint is part of the RBAC Roles API, which is open to Claude Enterprise organizations only.